"Where did this one come from, and whose is it?" is the question a car rental company's IT lead keeps asking about Claude add-ons. The developer has been answering from a hand-kept spreadsheet.

The Plugins API, which is for Claude Enterprise organizations only, records both answers on the marketplace, the container that holds plugins. Each marketplace has an owner and a source. The organization owns its marketplaces, and each member can also have personal ones.

The source takes one of four values. With `manual`, plugins are uploaded in claude.ai or, for an organization marketplace only, through the Plugins API. With `github`, `gitlab` or `public_git`, plugins are synchronized from a Git repository that the owner connected.

The developer can list marketplaces with `GET /v1/organizations/plugin_marketplaces`, using an Enterprise Admin API key with `read:plugins`, and match each plugin to one through the plugin's `marketplace_id`.